An SDK Maintainer in the Model Context Protocol (MCP) project, whose formal job is to steward that one component, notices an outdated example in a part of the project assigned to nobody he knows. He hesitates, unsure whether touching it would be overstepping.

MCP's governance encourages him to go ahead. Both Maintainers, who look after specific areas such as SDKs, documentation or Working Groups, and Core Maintainers, who drive overall direction, are encouraged to improve any part of the MCP project, whatever their formal maintenance assignments say.

His assignment defines what he is responsible for, and it does not limit where he may help. He still makes the improvement through the same contribution process that external contributors use, submitting a pull request instead of editing the repository directly.